# Recovery drill plan: restoring `data/` from a backup on Docker Compose

**Goal:** rehearse recovery of a Claude Enterprise MCP tunnel on Docker Compose after all of `data/` is lost and a current backup is available. On a research preview tunnel, the procedure applies only on release 3.0.0 or later.

**Preparation.** Note the install name. If it isn't `mcp-tunnel`, use the real name wherever a step or command says `mcp-tunnel`, including on linked pages. Open a shell in the install's deployment directory, where Docker Compose repair commands run unless a step says otherwise.

**Stage 1: restore.** Put `data/` back with the owner and mode it had before.

**Stage 2: update the server certificate.** The certificate inside a backup can be expired, so this stage comes before the containers. Read the cases from the top and take the first that matches:

1. The tunnel uses your own server certificate: copy in the current one.
2. The host is an added host, meaning not the first host: copy the certificate from the first host.
3. The host is the first host: renew the certificate.

```bash
docker compose run --rm -T setup renew-cert --output=dir:/data --renew-before=720h
```

**Stage 3: create both containers again.**

**What observers watch for**

- Containers created straight after stage 1, with the restored certificate left as it was.
- The renewal command run on a first host that uses your own server certificate. Case 1 matches earlier and wins.
- Setup run on an added host to get a certificate. That run can add a second certificate authority (CA) to the tunnel and replace the host's certificate.